How long to keep completed reconciliations and their supporting detail is governed by the organization's own document retention policy. How to prepare them is kept uniform by applying the same templates and procedures to every account. These two points are labeled "Retention" and "Standardization" in the best practices of the reconciliation skill, which ships in the finance plugin of Anthropic's knowledge-work-plugins repository on GitHub.